A user who wants to close an ERP invoice or bill against a blockchain transaction may know only one side of the pair. Finding ranked candidates for the missing side is the job of Step 3 in the `tres-invoice-bill-matching` skill of the TRES Finance plugin for Claude Code. A transaction hash leads to Branch A, and an invoice or bill ID or number leads to Branch B. No suggestions are needed if the user provides a hash and an invoice/bill ID together, so the skill sends Claude directly to Step 5, which configures the payment account and optional fiat alignment.